**Stopping a Claude Tag routine**

A Claude Tag routine, the scheduled work that Claude repeats in a team's channel, can be stopped by anyone in that channel. The person stops it by naming the routine, for example the weekly digest. Stopping is easy to reverse: a single message sets the routine up again later. Claude also lists the channel's routines when asked, which shows what is currently scheduled.